**A 400 error after defining an outcome**

Fatima, an analytics engineer at a grocery chain, has a report-writing agent. She adds a step that sends a `user.define_outcome` event to the session, and the request is rejected every time. She has spent an hour rereading her payload for typos.

Her agent runs on Managed Agents on Amazon Bedrock through the beta Claude API, and Amazon Bedrock does not support outcomes, the feature behind `user.define_outcome` and the `span.outcome_evaluation_*` events. A request that sends this event fails with a 400 error. When the error has details, `error.details.error_code` is `feature_unsupported_on_platform`.

Editing the payload will not help, so Fatima should remove the step from her Bedrock workflow. Her error handler can look for that code, but it should first check that details are present. The stream's return types list `BetaManagedAgentsBedrockUserDefineOutcomeEvent`, which does not mean Bedrock accepts the event.